The manager of a customer support team asks an engineer for a running read on the mood of live Zoom calls. The engineer's first question is whether every short piece of transcript needs its own request to a language model.

In the real-time sentiment analysis example from the RTMS skill of the Zoom plugin (anthropics/knowledge-work-plugins), the answer is no: text is analyzed in batches. Each segment that arrives in `client.onTranscriptData` is decoded with `buffer.toString('utf8')` and pushed onto an array. When the array holds 10 segments, they are joined with spaces and handed to `analyzeSentiment`, the example's function that calls a sentiment API. The result is logged and the array is emptied for the next batch.

```javascript
let recentTranscripts = [];

client.onTranscriptData(async (buffer, timestamp, metadata) => {
  const text = buffer.toString('utf8');
  recentTranscripts.push(text);

  if (recentTranscripts.length >= 10) {
    const combinedText = recentTranscripts.join(' ');
    const sentiment = await analyzeSentiment(combinedText);
    console.log(`Sentiment: ${sentiment}`);
    recentTranscripts = [];
  }
});
```